According to "Building AI agents for financial services," an Anthropic article from October 30, 2025, finance differs from industries where decisions can be reviewed later. Financial agents often make choices that immediately affect customer accounts, market positions or regulatory standing. The article says this demands fail-safe architectures. In such a design an agent can act quickly, but it always stays within predefined risk parameters that protect the customer and the institution alike.